Anthropic's guide "The AI investment firm" states that Claude doesn't provide investment, legal, tax or compliance advice. Each firm remains responsible for its own decisions and for its regulatory obligations. The guide also places human approval ahead of any use of the work: a person reviews and approves it before it goes to a client, gets filed or is acted on.